Grant writers at a nonprofit return to a proposal every few weeks, and the agent's working notes keep vanishing between visits. The developer's stopgap is a scheduled job that sends each session a pointless message to keep it fresh.

For self-hosted Claude Managed Agents on Docker Compose, a setting replaces that job. `CMA_SANDBOX_WORKSPACE_KEEP` in `.env` sets how long an idle session keeps its volume, the storage that holds its `/workspace` files. The value is in days or hours, such as `30d` or `12h`:

```bash
CMA_SANDBOX_WORKSPACE_KEEP=30d
```

A second `.env` variable is easy to confuse with the first. `CMA_SANDBOX_MAX_IDLE` sets how long a sandbox keeps running after a turn, and its default is 1 minute. A stopped sandbox doesn't lose the notes, because the next sandbox finds the same files. The grant writers' problem is volume removal, so `CMA_SANDBOX_WORKSPACE_KEEP` is the variable to change.